**Q: None of my Airwallex invoice numbers line up with my ledger. How does invoice-chase pair them?**

A: Airwallex numbers its invoices itself, in the style `INV-XXXX-0002`, and those numbers do not match a ledger invoice. What does match is the ledger invoice number stored in each invoice's `metadata`, so the invoice-chase skill in Anthropic's small-business plugin tells Claude to match on `metadata` first. Some invoices have no `metadata`, and subscription-generated invoices often lack it. For those, the skill says to resolve the invoice's `billing_customer_id` with the `retrieve_billing_customer` tool and then match on three things together: customer, amount and due date.